**We're trimming our login page down to email and password. The Claude sign-up only happens inside the connector flow anyway, so nothing breaks, does it?**

It breaks return visits. Someone who created an account by signing up with Claude while adding your connector never set a password with you, so an email-and-password form gives them no way back in. Put a Claude sign-in button on the login page, alongside whatever other options you offer. Think through one more group while you redesign: people who later lose access to Claude need a plan as well. Signing in with Claude is a Beta Service, so its endpoints, parameters and behavior can change, and it might not be suitable for production use.